A pull request for a furniture-assembly helper adds a step that copies a Google key file into the container image, so the pods on GKE "have something to log in with." The reviewer asks whether that step is needed.

It isn't. When code runs on Google Cloud, for example on GKE, Compute Engine, or Cloud Run, the SDK client for Claude Models on Google Cloud (Anthropic managed) automatically uses the service account attached to the workload. This comes through Application Default Credentials (ADC), which the client uses when no token provider or Google credentials object is passed. The attached service account still needs the IAM permission for each request, or Google Cloud returns HTTP 403.

Any credential source that ADC supports works. If the team later wants Workload Identity Federation or service account impersonation, it configures them as it would for any Google Cloud API.